**I'm templating `helper.conf` for both pods and VMs that call Claude via Idira SWA. How many variables do I need?**

One: `agent_address`, the socket of the Secure Workload Access (SWA) Agent. It is `/run/swa-agent/api.sock` on VMs and bare metal, and `/tmp/swa-agent/public/api.sock` on Kubernetes. The VM version of the spiffe-helper config looks like this:

```text
agent_address = "/run/swa-agent/api.sock"
cert_dir      = "/run/swa-agent/anthropic"
daemon_mode   = true

jwt_svids = [{
    jwt_audience       = "https://api.anthropic.com"
    jwt_svid_file_name = "token"
}]
```

Every other line is shared. spiffe-helper writes the JWT-SVID identity token to a file named `token` under `cert_dir`. Check that your workload can read it, and keep everything else out, since any reader can call the Claude API as the workload.